**Before we go live: what threat does a MIP label check in Inference hooks really address?**

It catches mistakes, such as someone uploading a labeled document by accident. It doesn't stop a member who sets out to get around it. A Microsoft Purview sensitivity label (MIP label) is only text in the file, and anyone who can edit the file can change or remove it before uploading.

Two practices follow for your AI security server under Inference hooks file checks (beta, Claude Enterprise). Don't allow a file only because no label was found. And before you rely on the rule, test it with files that your own organization labeled.